**Jumping to a character on a line in Claude Code's vim mode**

To move straight to a particular character in a Claude Code prompt while in vim NORMAL mode, choose a direction and a landing spot. Landing on the character takes `f{char}` going forward or `F{char}` going backward. Stopping short of it takes `t{char}` (just before the next one) or `T{char}` (just after the previous one). All four look only at the current line. Run the last jump again with `;`, or in the opposite direction with `,`.